Every pull request opened by a listed bot gets a separate spending limit for Claude's PR Steward, shared across all of its sessions there, and the default is $10. You can choose any number from 5 to 50 instead. Allow up to five minutes for an edit to take effect; a given pull request picks up the new value only when PR Steward next starts on it. This example from `.claude/skills/steward/SKILL.md` sets $20 with the `max_usd_per_pr` key:

```yaml
steward:
  bot_authors: ["bot:renovate"]
  max_usd_per_pr: 20
```